When an MCP tunnel's page in claude.ai lacks a **Connect tokens** section, or displays **Beta token** or a **Beta** badge, that tunnel comes from the research preview. Any one of these signs is enough to tell. The check matters before configuring the MCP tunnel stack in Claude Enterprise, because owners of such a tunnel should begin with the separate procedure for upgrading from research preview.